**When a cleanly ended stream counts as a dropped connection**

Claude Code can regard a response as a dropped connection even though the gateway ended the body cleanly. This happens when a content block had already begun and the body finished before the closing events arrived. To avoid it, an LLM gateway relays every event of the stream in its original order up to the end. The event whose absence triggers this treatment is the final `message_delta`, which together with `message_stop` concludes the sequence.